**Q: Does every system connected through Claude Tag's Federated agent access get Claude's token the same way? I assumed they all just read a bearer header.**

There are two delivery paths for the Claude Tag identity token, the signed JSON Web Token (JWT) that names your organization and the calling agent. A gateway that you run receives it in the `Authorization: Bearer` header and verifies it directly. AWS, Google Cloud, or your own authorization server receives it in a token exchange instead, and returns one of its own credentials. So your assumption holds for a gateway only. For a cloud role, a Google Cloud identity, or an authorization server, configure the exchange side to accept the token and issue its credential in return.